**Whole-object replacement when editing a federation rule**

Although updates to a workload identity federation rule in the Claude API are partial, two nested objects are not merged with their stored versions. Whatever you send becomes the entire object, so include every matcher you want kept; all populated matchers have to pass. The two objects are `match` and `target`, the latter being a `service_account` target in every case at present. The rule's issuer cannot be changed at all, because Update Federation Rule treats `issuer_id` as immutable.